A theater's marketing assistant complains that the lettering on many computer-made posters looks pasted on in a default typeface. She asks how lettering is supposed to be chosen when Claude makes the piece.

Anthropic's canvas-design skill, kept in the anthropics/skills GitHub repository, gives Claude specific directions. When writing text, it should use different fonts and search this directory:

```
./canvas-fonts
```

It may also go further, since the skill says to download and use whatever fonts are needed to make the work a reality.

The second direction concerns how type relates to the picture. Claude is asked to get creative by making the typography part of the art itself: "if the art is abstract, bring the font onto the canvas, not typeset digitally." Whatever the approach, the skill calls sophistication non-negotiable.